Every night a cron job at a sheet-music transposition service wipes a shared scratch folder, because all of the Claude agent's jobs run in the same long-lived container. The developer would prefer that each job start from a clean image.

With a self-hosted Claude Managed Agents environment, the `ant` CLI can hand each work item to a script of yours instead. On the host, add `--on-work`:

```sh
ant beta:worker poll --environment-id env_... --on-work ./start-container.sh
```

The poller runs `start-container.sh` once per work item, and that script starts a fresh container for the session. The container's entrypoint is the companion command, which executes the agent's tools:

```sh
ant beta:worker run --workdir /workspace
```

One exception applies. The CLI worker does not mount memory stores, so a session that needs them should have the SDK worker (`EnvironmentWorker.handle_item()`) as its entrypoint.